**Mid-conversation system message: operator priority at the tail of the history**

A mid-conversation system message is a `{"role": "system"}` entry that a developer adds to the end of `messages` in the Claude Messages API. Its instruction has the priority of the application operator, just as top-level `system` text does, yet it avoids the cache miss that comes from editing that field. Nothing before it changes, so the stored prompt cache entry keeps matching, and the appended message is the only fresh input. It needs a supported model, for example Claude Opus 5.6 or Claude Sonnet 5.6.